One small state file holds a single "last seen" time for a city parking app's sync job. The job now has to track both Anthropic's flagged cases and Anthropic's messages about them, and one value won't serve both.

The Safety Cases API, in beta under the Compliance API, uses a different timestamp for each list, so the file needs two entries.

For Safety Cases, the job saves the largest `updated_at` it has read and passes it as `updated_at[gte]` on the following run. The very first run omits that filter.

For Safety Notices, the job polls `GET /v1/compliance/review/notices` with `created_at[gte]` and `order=asc`, and saves the largest `created_at`. Creation time is the only marker available there: a Safety Notice never changes, so it has no `updated_at`, and the notices list has no `order_by`.